**Amazon Bedrock and Google Cloud: checks before securing an agent**

Amazon Bedrock and Claude Models on Google Cloud (Anthropic managed) both offer Claude Managed Agents in beta, and each comes with a security caveat. On Amazon Bedrock, some security settings are unavailable or have other defaults, so find out what differs first. On Claude Models on Google Cloud (Anthropic managed), learn how access through Google Cloud IAM works before depending on workspaces to limit access.